Update Bundle Repositories is the beta Claude API organization endpoint for Claude Tag that replaces the GitHub repositories a Bundle grants Claude write access or read-only access to. It uses the POST method on a path that contains the Bundle's ID:

```
POST /v1/organizations/claude_tag/bundles/{bundle_id}/repositories
```

Not every Bundle can be changed this way. Some Bundles are managed in claude.ai, and an attempt to update one of them through this endpoint returns 400.